The request builder in a property-listing assistant only ever appends messages, and a code review confirms it. Yet long conversations on Claude Fable 5.2 still come back with 400 errors about earlier reasoning.

Claude Fable 5.2 has preserved thinking: a `thinking` block is tied by its `signature` to the `system` prompt, the `tools` and the messages before it, and the Claude API requires a match on replay. Indirect changes count as much as explicit edits, so reading the builder alone doesn't settle the question. Three places deserve a look:

- **URLs.** An earlier turn links a listing photo, and the bytes behind that address were replaced.
- **MCP.** The tool list from an MCP server is unpinned and differs between requests.
- **Proxies.** A gateway alters the request on its way out.

If any of these applies, the assistant needs a preserved-thinking migration.